The `session.thread_terminated` webhook in Claude Managed Agents (beta) does not mark a subagent completing its task, because a subagent that finishes its work goes `idle`, not `terminated`. Other thread kinds end differently. An advisor thread terminates once its consultation completes. The threads of a workflow run terminate when the server archives them, which happens by the end of the run.